A complex task can have several distinct aspects, and each aspect may be covered by a different set of custom instructions for Claude. In that situation, more than one of those instruction sets can become active at the same moment. Anthropic calls these instruction sets skills, each defined in a SKILL.md file, and its November 19, 2025 guide "How to create Skills" says simultaneous activation is possible when the skills involved handle different aspects of the task.